**Where `document` blocks may appear in Claude API messages**

`document` blocks are restricted by role in Claude API version `2026-10-21`. Putting one directly into an `assistant` message makes the request fail with a 400 error, so documents go in `user` messages. The restriction concerns direct placement only. When a document sits inside another block, for example a web fetch tool result that Claude returned earlier, the request is still accepted. The rule applies to Messages API requests, token counting, and Message Batch requests created with this version.